**I figured going through Google Cloud means giving up some models for compaction and preserved thinking. Which ones do I lose compared with the Claude API?**

None. Claude Models on Google Cloud (Google managed) matches the Claude API here, and so does Microsoft Foundry (hosted on Anthropic). All three offer the feature in beta through the Messages API for the same nine models: Claude Fable 5.2, Claude Mythos 5.2, Claude Fable 5.1, Claude Mythos 5.1, Claude Opus 5.6, Claude Opus 5.5, Claude Sonnet 5.6, Claude Sonnet 5.5 and Claude Haiku 5.5. On any of them, the API can summarize older turns while the thinking blocks in kept turns stay valid, provided the feature's conditions hold. Send the `compact-2026-09-04` beta header. Microsoft Foundry (hosted on Azure) is a separate case with four models.